Forty early users are now in a nurse's shift-swapping app, and she loses her evenings to follow-up emails, calendar invites and bug reports.

According to Anthropic's Founder's Playbook, Claude Cowork can handle this important but tedious work during the MVP stage, when a minimum viable product is in front of real users. It can build and maintain user contact lists, run outreach sequences, schedule feedback sessions, triage bug reports and track iteration cycles. The same MCP integrations that managed discovery logistics in the Playbook's earlier Idea stage apply here. The guide's exercise also has Cowork write a weekly synthesis of what has come in, and it sets an order for reading it. She reviews the synthesis herself first. Only after that does she ask Claude to analyze the information for significant points she may have overlooked.